BGR order, which the code comments call the Windows format, is how the Zoom Video SDK Windows YUV-to-RGB example in the Zoom plugin of anthropics/knowledge-work-plugins stores its converted pixels. Each pixel takes three bytes starting at `yIndex * 3`, where `yIndex` is the pixel's position in the Y plane. Blue is written first, green second and red last.

```cpp
// Store as BGR (Windows format)
int rgbIndex = yIndex * 3;
rgbBuffer[rgbIndex + 0] = (unsigned char)B;
rgbBuffer[rgbIndex + 1] = (unsigned char)G;
rgbBuffer[rgbIndex + 2] = (unsigned char)R;
```